**Our files carry Microsoft Purview labels. If someone uploads one to Claude, can I see the label through an API?**

Yes. The Compliance API Activity Feed shows Microsoft Purview sensitivity labels, also called MIP labels, for files that members upload to a chat or a project.

The Activity Feed is the record of authentication, chat, file, project, administrative, and platform activity across your organization, available at `GET /v1/compliance/activities`. Calling it requires the `read:compliance_activities` scope on a Compliance Access Key or an Admin API key, and the Compliance API has to be enabled for your organization.